A grant application asks a community radio station to state the running cost of its planned fact lookup tool for presenters. The volunteer developer expects about 25,000 online lookups a year through the Claude API and needs a figure.

Claude's web search tool is priced in two parts on the Claude API. The first is $10 USD per 1,000 searches, so 25,000 searches come to $250. The second is standard token costs for the content that the searches generate, because search results count as input tokens. Writing only $250 on the form would understate the total.

A trial run gives real numbers for both parts. Each Messages API response has a `usage` object, in which `server_tool_use.web_search_requests` counts searches and fields such as `input_tokens` and `output_tokens` count tokens. Searches that fail with an error are not billed.